Helping people without technical training automate repetitive tasks has been one company's work for more than ten years. Its Lead Product Manager of AI, Reid Robinson, described the core of the business as "enabling non-technical people to build things they didn't think possible," and spoke of a long-held mentality of helping people become builders. The company is Zapier, the subject of an Anthropic case study on Claude Enterprise.